Aisha administers the Claude Code gateway for a logistics company. After upgrading, it refuses to start, though her configuration had loaded fine before. She also wants to set a Desktop option that the gateway never used to accept.

Claude Code 2.1.232 made the gateway's boot checks stricter and its Desktop coverage wider. The `desktop:` overlay began accepting every released Desktop setting, where it previously took 11 hand-listed keys. Those settings are validated at boot against Desktop's own schema, and unknown or invalid keys fail boot.

Two other mistakes also began failing at boot, instead of silently matching no one or granting admin access: empty entries in `managed.policies[].match.groups` or `admin.admin_groups`, and malformed `email_domain` values. A value counts as malformed when it is empty or contains `@`, whitespace or commas. Aisha should check each of these places.